**Q: Interface pAE under 10 is the pass mark for a designed binder whichever structure predictor I run, correct?**

Only for one setup. The cutoff applies to the interface pAE (predicted aligned error), reported as "pAE_interaction", from AlphaFold2 (AF2). Bennett et al. (Nat Commun 2023) ran AF2 with a target template plus an initial guess and reported "sharp increases in success rates for designs with pAE_interaction < 10". That value became the conventional pass mark and is also part of RFdiffusion's in-silico success definition. The thresholds reference of Anthropic's binder-gauntlet skill (anthropics/life-sciences) warns that the < 10 mark is calibrated for AF2 with initial guess, and that PAE values from other predictors have not been calibrated this way.